A school district's bus-routing assistant, written in Python, needs its own log entry around every tool call, so the developer writes the agentic loop by hand on the Claude Messages API.

The loop repeats while `stop_reason` is `tool_use` or `pause_turn`. It runs tools only at `tool_use`. It appends each such turn's full `response.content`, which preserves the `tool_use` blocks. Every `tool_result` carries the matching `tool_use_id`.

```python
for _ in range(20):  # cap the turns
    response = client.messages.create(
        model="claude-opus-5-6", max_tokens=16000, messages=messages, tools=tools
    )
    if response.stop_reason not in ("tool_use", "pause_turn"):
        break
    messages.append({"role": "assistant", "content": response.content})
    if response.stop_reason == "tool_use":
        # run_and_log is the app's helper: one tool_result per call,
        # each with the matching tool_use_id
        messages.append({"role": "user", "content": run_and_log(response.content)})
```

`pause_turn` comes from server-side tools reaching their iteration limit; resending the messages resumes the turn. A loop that sets `pause_after_compaction` continues on `compaction` too.